Prompt cache entries in the Claude Messages API are reported for two lifetimes, 5 minutes and 1 hour. Input tokens used to create the 1 hour entry are counted in `ephemeral_1h_input_tokens`, while those used for the 5 minute entry are counted in `ephemeral_5m_input_tokens`. Both numbers have a default and a minimum of 0. They belong to `cache_creation`, an object inside the response's `usage` that may itself be null.